An `anthropic_beta_agent` block, part of the Anthropic Terraform provider (beta), packages a model, a system prompt and tools into one Claude Managed Agents agent:

```hcl
resource "anthropic_beta_agent" "assistant" {
  name        = "quickstart-assistant"
  description = "General-purpose assistant with the built-in toolset."

  model = {
    id = "claude-opus-5-6"
  }

  system = "You are a concise, careful assistant."

  tools = [
    {
      agent_toolset_20260401 = {
        configs = [
          { web_search = { enabled = false } },
          { web_fetch = { enabled = false } },
        ]
      }
    },
  ]
}
```

Any change to the agent publishes a new version on the server. The resource exports `version`, which you can use for pinning.